Jonas runs a weather-station data service behind a Model Context Protocol (MCP) server. To avoid asking the login service about the same token on every request, he added a lookup table that stores tokens in plain text alongside each verdict and clears itself once a day.

His server validates opaque tokens through token introspection (RFC 7662), meaning it asks the authorization server about each token. Two rules apply to an MCP server that caches tokens or introspection results. It should encrypt the tokens, and it should delete each cache entry by the time that entry's token expires.

For Jonas, that means replacing the plain-text values with encrypted ones and dropping the daily sweep in favor of a per-entry deadline. The introspection response's `exp` field, which his server must already confirm is in the future, supplies that expiry.